# Agent Skills: a timeline of standardization and adoption

Agent Skills are Anthropic's format for packaging domain expertise as folders of instructions, scripts and resources around a SKILL.md file.

**Just after launch.** Anthropic enhanced Claude for the financial services sector with six skills for finance professionals: DCF model builder, comparable company analysis, earnings analysis, initiation coverage, due diligence and pitch materials. The DCF (discounted cash flow) skill builds models with WACC calculations and sensitivity analysis.

**December 2025.** Anthropic published Agent Skills as an open standard.

**September 2026.** As of this month, by Anthropic's count, 1 million skills had been published and nearly 280 million installed.

**October 22, 2026.** Anthropic donated the standard to the Agentic AI Foundation under the Linux Foundation, which is also the home of MCP, the standard for connecting agents to external tools and data. Anthropic believes that skills, like MCP, should be portable across tools and platforms, so that the same skill works in Claude or on other AI platforms.

**Reach.** Skills can be used in any agent product that supports the open standard, and Anthropic reports that more than 70 agent platforms have integrated it. Within Claude they are available in claude.ai, Claude Code, the Claude API and Claude Managed Agents.

**How skills changed along the way.** Anthropic noted three trends as adoption grew: skills became more complex, they worked alongside MCP, and non-developers built them. The earliest skills were simple documentation references. Later ones became multi-step workflows that coordinate data retrieval, complex calculations and formatted output across multiple tools.